A marketing operations specialist reviews the failure log from a script that syncs online seminar sign-ups. Three unfamiliar numbers from Zoom keep appearing, and he needs to tell the developer what to check.

The Zoom plugin, a partner-built plugin in Anthropic's knowledge-work-plugins repository, lists all three in its table of Zoom error codes.

Code `124` comes with HTTP 400 and means an invalid parameter: the type or value is wrong, so the parameters should be validated against the API docs.

Code `1001` comes with HTTP 404 and means the user does not exist. The cause is an invalid userId or wrong usage of the `me` keyword, so the developer checks the userId and reviews the `me` rules.

Code `3000` also comes with HTTP 404 and reads "Cannot access webinar info". The webinar doesn't exist or there is no access to it, so the webinarId and the scopes should be checked.